**Q: Is there any cap on how often I can add the same person to a Zoom event or change their registration status?**

There are two, and both are counted per registrant, meaning per person being registered. The rate-limits reference in the Zoom Plugin, a partner-built Claude plugin in Anthropic's knowledge-work-plugins repository, lists them among Zoom's special limits for meeting and webinar operations:

| Operation | Limit | Reset |
|---|---|---|
| Registrant Addition | 3/day per registrant | 00:00 UTC |
| Registrant Status Updates | 10/day per registrant | 00:00 UTC |

Additions have the smaller allowance, at 3 per day, while status updates get 10 per day. Both limits reset at 00:00 UTC, so a registrant whose allowance is used up has it again after midnight UTC.